**Running a shell command as a Claude Code background session**

A shell command could be run as its own background session, one that can be attached to and later detached from, once Claude Code 2.1.154 shipped on May 28, 2026. There were two entry points. From a shell, the form was `claude --bg --exec '<command>'`. Inside `claude agents`, the user typed an exclamation mark, a space, and the command:

```text
! <command>
```